What happens if a file is removed while Claude is still working with it? In the Claude Files API, the file may persist inside active Messages API calls and the tool uses tied to them, even as access through the API ends shortly after removal. There is no undo, since deleted files are unrecoverable. Files that users remove are deleted in accordance with Anthropic's data retention policy. All of this describes the effect of `DELETE /v1/files/{file_id}`.